**Skill and subagent precedence in Claude Code**

Skills and subagents resolve name clashes in opposite directions in Claude Code, provided your organization hasn't deployed a same-named one through managed settings. For skills, your personal skill is used over the project's. For subagents, the project's is used over your personal one. A plugin skill, meaning a skill that a plugin packages, is prefixed with the plugin's name, so you can use both it and your own skill.